Sofia's team builds a property-management product in PHP and reaches Claude through Amazon's model service. She wants to try Anthropic's managed agent offering without changing cloud providers, and she needs to know which SDK release makes that possible.

Anthropic PHP SDK version 1.16.0, released on 2026-12-01, added support for Claude Managed Agents on Amazon Bedrock. A project pinned to an earlier version lacks that support, so Sofia's first step is to raise the dependency to 1.16.0 or later.

While she is upgrading, she should review her error handling, because version 1.16.0 also added the `storage_not_ready` error code. Her code can check for it with `getErrorCode()` on an `APIStatusException`, which the PHP SDK introduced in version 1.5.0 (2026-11-04).